Four kinds of check can decide whether a Claude API federation rule applies to a verified JWT: `audience`, `claims` (a map from claim names to string values), `condition` and `subject_prefix`. When creating a rule, `audience` alone is not sufficient: at least one of `claims`, `condition` or a `subject_prefix` that is not wildcard-only like `*` is required, and an `iss` claim equal to the issuer's own `issuer_url` does not count. The rule returned by the beta endpoint `POST /v1/organizations/federation_rules` (Create Federation Rule) carries these fields in its `match` object.